Weeks after a checkout outage, an online furniture retailer's finance dashboard shows three engineers still holding emergency-sized Claude budgets. The developer who automated the raises never wrote the step that undoes them.

The Spend Limits API for Claude Enterprise organizations offers two ways back, to run when the incident system marks the incident closed. The choice depends on whether the member had a per-user override, a cap set on that one person, before the raise.

- **The member had an override:** restore the cap recorded before the raise by setting it with `POST /v1/organizations/spend_limits`.
- **The member had none:** delete the temporary override with `DELETE /v1/organizations/spend_limits/{spend_limit_id}`. The member returns to the limit they inherit, or to unlimited if no default exists at any level.

Both calls need an Enterprise Admin API key with the `write:spend_limits` scope.